A legal operations manager has been asked to brief the litigation team on Monday. The head of the team wants a plain inventory: if they add the Claude marketplace plugin for lawsuits, which named pieces come with it?

The listing for the Litigation Legal plugin shows seven items under "What's included." The brief-section-drafter drafts a brief section in house style. The chronology item builds or updates a chronology of dated events, and claim-chart builds or reviews a patent or civil element chart. The cold-start-interview captures risk calibration, landscape and house style, while customize changes one thing in the practice profile without repeating that interview. The demand-draft item drafts a demand letter from a completed intake. The seventh, docket-watcher, is described as a scheduled agent that watches court dockets for matters in the active portfolio.